# How to turn on Claude's web search tool in the Claude API

Claude has a built-in web search tool that searches the internet for current or specialized information when answering a user's question. Setup takes three steps.

**Step 1: Enable the tool for your organization.** The Web Search tool cannot be used until your organization switches it on in the settings console. The setting is at https://platform.claude.com/settings/capabilities.

**Step 2: Write the schema.** With other tools, you supply the implementation yourself. Web search is different: Claude handles the entire search process automatically, and your part is a small schema object that enables it. The required fields are `type`, `name` and `max_uses`. In Python:

```python
web_search_schema = {
    "type": "web_search_20250305",
    "name": "web_search",
    "max_uses": 5
}
```

The schema holds no search function, and none has to be written elsewhere in your application. The `max_uses` value of 5 caps the number of searches that Claude can perform.

**Step 3: Add the schema to the request.** Put `web_search_schema` in the `tools` array when you make the API call:

```python
tools = [web_search_schema]
```

From here, Claude automatically decides when a web search would help answer the user's question. Suppose your server asks about the latest quantum computing developments. Claude can search the web and then write an answer based on the results that it finds, while your code has contributed only the question and the schema.